**Three steps in a fixed order: rejoining a session's event stream (Managed Agents, Java SDK)**

A Managed Agents session records its activity as events, and a Java client can follow them live over a server-sent events (SSE) stream through the SDK's `client.beta()` namespace. A client that rejoins mid-session works from two views of the same activity: the stored history and the live stream. Because one event can appear in both, the reconnect pattern has three steps.

First, the client opens the stream with `streamStreaming(session.id())` in a try-with-resources block. From that moment the open stream buffers live events, including those that arrive while the history is being listed. Second, it lists past events and records every id in a `HashSet<String>`. Third, it tails the stream and skips ids it already holds.

```java
try (var stream = client.beta().sessions().events().streamStreaming(session.id())) {
    var seenEventIds = new HashSet<String>();
    for (var past : client.beta().sessions().events().list(session.id()).autoPager()) {
        Optional<Map<String, JsonValue>> obj = past._json().orElseThrow().asObject();
        seenEventIds.add(obj.orElseThrow().get("id").asStringOrThrow());
    }
    for (var event : stream) {
        Optional<Map<String, JsonValue>> obj = event._json().orElseThrow().asObject();
        if (!seenEventIds.add(obj.orElseThrow().get("id").asStringOrThrow())) continue;
        if (event.isSessionStatusIdle()) {
            if (!event.asSessionStatusIdle().stopReason().isRequiresAction()) break;
        }
    }
}
```

The call to `seenEventIds.add` returns false for an id that is already in the set, so one line both tests and records the event. `JsonValue` comes from `com.anthropic.core`, and iterating the stream directly with `for` needs Java SDK 3.3.0 or later.

An idle status event does not always end the loop. When its stop reason is `requires_action`, the session is waiting on the client, which keeps streaming and answers each paused tool call at that call's own event. The listing omits those answering branches for brevity. Any other idle stop reason breaks the loop.